**I grabbed a session mid-run to see what it had consumed. Is that the right moment, and am I looking at the right property in C#?**

Wait a little longer: fetch a Claude Managed Agents session (beta) after it goes idle to read the latest totals. The property you want is `Usage` in the C# SDK, the same name Go uses, and it corresponds to the `usage` field on the session object.

Everything in it is cumulative for the session. It holds four kinds of information: token counts, server tool use, active time, and the tracked list cost, which is the session's consumption priced at public list rates. Once the session's `status` is `"idle"`, retrieve it again and read the values from there.